Marta, a data analyst, works in `/Volumes/USB/project` and asks Claude to delete an old sibling folder. She uses Manual mode, allows `rm` through a permission rule, and launched Claude Code with `CLAUDE_CODE_DISABLE_MOUNTED_DRIVE_RM_PROMPT=1`. A prompt appears anyway, and she suspects the variable didn't take effect.

```bash
rm -rf /Volumes/USB/other
```

The variable turns off only the mounted drive prompt, whose reason reads `Dangerous rm operation on mounted drive path`. Marta's prompt doesn't carry that reason. It appears because `/Volumes/USB/other` lies outside her working directories, and Claude Code still asks about such a target in Manual mode, even with an allow rule for `rm`.

To stop that prompt, she adds a directory that contains the target to the session. For `/Volumes/USB/other`, `/Volumes/USB` is such a directory.